Tomas wants to swap the single entry `build01.dev.example.com` for the wildcard `*.dev.example.com` without interrupting developers who have Claude Desktop sessions running on that build server over SSH. His organization delivers `sshHostAllowlist`, the list of hosts allowed for SSH remote sessions, from the Enterprise Admin Console, and some laptops run older releases.

When the admin console or a bootstrap server delivers the allowlist, he replaces an entry in two steps:

1. Add the new entry and keep the old one, so the list reads `["build01.dev.example.com", "*.dev.example.com"]`.
2. Remove the old entry after Claude Desktop has restarted on users' devices.

The order matters because a device that applies a list that no longer allows the host refuses new sessions there and, from version 19.28495.1, ends running ones. Claude Desktop 20.24353.0 or later also accepts a replacement in one change, provided that no other change needing a restart accompanies it.